Every time Yusuf, an embedded-systems programmer, starts the Claude Code CLI, it comes up with an old model ID and fails with "There's an issue with the selected model". He picks a working model with `/model` each morning, and the next day the wrong one is back.

A wrong model that keeps returning means a stale model ID is set somewhere. Claude Code allows a model to be set in several places, and those places have a priority order. Picking again each day doesn't remove the outdated value.

The fix is to check the places where a model can be set, in priority order, and remove the stale value. `--model` and the `ANTHROPIC_MODEL` environment variable are two ways of setting a model, so Yusuf looks at both and finds the old ID in an `ANTHROPIC_MODEL` line he wrote months ago.